Nightly reporting jobs at a property-maintenance company are rationed, because an operations lead assumes every call to Anthropic burns tokens. As a result, the cost of their Claude API work-order triage bot is guessed from sample prompts.

The rationing isn't needed for spending reports. Requests to the Usage and Cost Analytics API (`GET /v1/organizations/analytics/usage` and `GET /v1/organizations/analytics/cost`) are report reads. No model runs and no tokens are consumed. When the organization holds a credential for this API, its real numbers are preferred over an estimate of where tokens go.

The care belongs in the query itself. The API has date limits, row paging and rules for empty results, and these shape every read. The team should learn those rules before the first query, so that the job asks for a valid range and reads the returned rows correctly.